A design agency's operations manager, Tomas, is the only admin for its Claude Enterprise account. Finance wants spending visible and capped soon, and he has no team to help him build anything elaborate.

Anthropic's webinar "Controlling Cost and Maximizing Value: Guidance for Enterprise Admins" walks through a lightweight setup that, according to Anthropic, one admin can turn on the same day to keep spend visible and within the limits the admin sets. It has five parts: model defaults; spend limits with threshold alerts; per-teammate spend visibility; natural language cost answers from Analytics Chat; and usage and cost reporting through the Analytics API. For Tomas, the limits and defaults address finance's request for a cap, while the visibility, chat and API pieces address the request to see where money goes.